**I want a dashboard metric proving our Claude prompt cache gets hit. What should my Java service read off each response?**

Read the usage object that comes back with the message. The Claude Java SDK exposes two cache counters on `response.usage()`. The first, `cacheCreationInputTokens()`, covers input tokens that went into creating the cache. The second, `cacheReadInputTokens()`, covers input tokens read from the cache, which is what a cache hit produces.

```java
Message response = client.messages().create(params);

System.out.println("cache creation: " + response.usage().cacheCreationInputTokens());
System.out.println("cache read: " + response.usage().cacheReadInputTokens());
```

Record both values per request. Here `params` is a `MessageCreateParams` in which you marked content with `CacheControlEphemeral`, for example a system prompt passed through `.systemOfTextBlockParams(...)`. The two usage fields are the way to verify that the marker is producing hits.